An economics lecturer is preparing a unit on energy markets. He wants one data connection for Claude that can handle several kinds of questions: what crude costs today, what it cost in the past, and what contracts for later delivery are trading at. Before adding anything, he wants to know how broad a single plugin can be.

The plugin "OilPriceAPI — Oil, Gas & Commodity Prices," listed in the Claude marketplace, states its scope in one line: "26 tools: spot, history, futures, alerts, market briefs." Each of his questions falls under one of those areas. Today's price is a spot price, past prices belong to history, and later-delivery contracts are futures. The two remaining areas among the 26 tools, price alerts and market briefs, come with the same plugin.